**The connector listing for a server that a plugin already uses**

A connector listing in Claude's Connectors Directory gives the author's organization the remote MCP server's details, its authentication configuration and its dashboard. The listing also lets the author pair the server with a plugin. For these reasons, an author whose plugin already points at the server should still submit that server, choosing **MCP connector** in the developer portal at claude.ai/directory/manage.